**How meeting media reaches transcription and analysis**

Transcription and analysis of a Zoom meeting take place in an AI pipeline, and that pipeline needs raw audio and raw video to work on. In the design laid out by the meeting-bots guide of the partner-built Zoom plugin for Claude, the component that supplies this media sits between the meeting and the pipeline and communicates with the meeting both ways. That component is a Linux bot running the Zoom Meeting SDK.